`computer_20251124` is the earlier computer use tool, and its status on Claude Opus 5.5 (`claude-opus-5-5`) differed by platform at the September 22, 2026 launch:

- Claude API: returned a 400 error
- Claude Models on Google Cloud (Google managed): returned a 400 error
- Amazon Bedrock: kept working

On the two platforms that rejected it, computer use with Claude Opus 5.5 required the `computer_toolset_20260801` toolset.